**Q: An event from my Claude Managed Agents session arrived with `processed_at` filled in, and I never saw a queued copy. Did I miss one, or should the UI just mark it acknowledged?**

Mark it acknowledged. Decide from the current value alone: `null` is pending, and a populated timestamp is acknowledged, first sighting included. In TypeScript, with `onQueued` and `onProcessed` as your own UI callbacks:

```ts
if (event.processed_at == null) onQueued(event.id)
else onProcessed(event.id, event.processed_at)
```

For three types no queued copy exists: `user.define_outcome`, `user.custom_tool_result` and `user.tool_result` are processed on receipt and echoed with the timestamp set. Logic that insists on a `null` sighting before it accepts a timestamp leaves those three pending forever. `user.message` does go through both states.